**My cleanup script for every chart is one `helm uninstall` line. Any reason `cma-sandboxes` needs special handling?**

Yes, and it affects isolation. For this Claude Managed Agents (beta) chart, `helm uninstall` by itself removes the network policies but not the sessions' sandboxes. Those keep running with the policies gone. Change your script so that it stops the dispatcher (the component that gives each session a pod) and deletes the sandboxes before it removes the chart. The order matters, so take the exact sequence from the Removal section of the chart's install guide in the `anthropics/anthropic-cli` GitHub repository.